Before recommending a set of example prompts to his junior developers, a tech lead named Marek wants to know whether they come from somewhere credible or were simply made up. For the Claude Code prompt library, the origin is stated. Its copy-paste prompts are based on patterns from four published Anthropic resources: Common workflows, Best practices, the blog post "How Anthropic teams use Claude Code", and the Scaling agentic coding guide.

Marek can point his team to whichever one matches their need. Common workflows has step-by-step guides for core tasks, and Best practices covers prompting patterns and project setup. The blog post, at https://claude.com/blog/how-anthropic-teams-use-claude-code, describes real workflows from Anthropic teams. The Scaling agentic coding guide is the enterprise adoption guide. The library's prompts remain starting points that each developer adapts with their own file names and numbers.